**60 hours to 5 hours: time to quality at AirOps**

A drop in time to quality from 60 hours to 5 hours is the figure that Alex Halliday, CEO of AirOps, gave in Anthropic's customer case study on his company, which builds agents that produce marketing content for AI search visibility. Halliday said previous orchestration frameworks had been brittle, and he described development with their replacement as straightforward and more powerful. That replacement was the Claude Agent SDK, a toolset for developers building agents on top of Claude Code.